**Common frontmatter errors in slash commands**

The plugin-dev frontmatter reference lists three common errors in the frontmatter of Claude Code slash commands, each with a fix. For invalid YAML syntax, the fix is to validate the YAML. An incorrect tool specification, meaning Bash with no command filter, is corrected with the `Bash(git:*)` format. An invalid model name is replaced with `sonnet`, `opus` or `haiku`. The last two mistakes look like this:

```yaml
allowed-tools: Bash  # ❌ Missing command filter
```

```yaml
model: gpt4  # ❌ Not a valid Claude model
```